Server-executed tools shift the running of code from the application to Anthropic. In the Claude API they are the option to pick for web search, web fetch and a code sandbox, through `web_search`, `web_fetch` and `code_execution`. The application enables the tool in its request and then reads results rather than producing them, so it never builds a `tool_result` block for these tools. It steps in mainly when the loop pauses with `pause_turn` or when the turn also calls a client tool.